**What exactly is a "skill" in the Claude Agent SDK? I keep seeing the word and can't tell if it's a library I install.**

Think of it as a file of written know-how. Agent Skills give Claude specialized capabilities, and Claude brings one into play when it is relevant to the task. In the Claude Agent SDK, every skill is packaged as a `SKILL.md` file that holds instructions and descriptions. A skill can also ship with supporting resources, but those are optional, so instructions and descriptions alone are enough to make one. For instance, if your agent has a skill for handling PDFs and the user asks it to process a PDF document, Claude can invoke that skill for the job.